Two camps have formed in a CTO's office. The on-call staff want the old order system moved to new technology with nothing else altered. Longtime developers want to clean up years of shortcuts, and sales wants new features. The CTO is tempted to start and sort it out later.

Anthropic's forward deployed engineers describe this split in their September 2026 code modernization guide. In their experience, people closest to production want a transform modernization, with the stack swapped and behavior held constant, to contain risk. Engineers who want to pay down tech debt and business stakeholders with new requirements often want a reimagine, a rebuild with modified behavior. The authors call both positions reasonable but warn that an unresolved question resurfaces later as an argument over whether a given change is "correct." Building consensus on the path adds initial friction and streamlines the project as a whole.